`include_archived`, `include_default` and `max_items` are optional arguments of the `anthropic_beta_workspaces` data source in the Anthropic Terraform provider. The Boolean `include_archived` sets whether archived Workspaces are in the response. The Boolean `include_default` sets whether the organization's default Workspace is in the response. `max_items` is a number, the maximum count of items to fetch; when it is unset or 0, all items are fetched.

```hcl
data "anthropic_beta_workspaces" "all" {
  include_archived = true
  include_default  = true
  max_items        = 0
}
```